**Q: My understanding is that the Zoom Phone REST API is the way to put a working softphone inside our web app. Have I got that right?**

Not according to the routing guardrail in `build-zoom-phone-integration`, the Zoom Phone reference skill in the partner-built Zoom plugin in Anthropic's knowledge-work-plugins repository. When the user needs embedded softphone behavior in a web app, the skill says to use Zoom Phone Smart Embed, the surface built on an iframe plus postMessage. The Phone REST API and webhooks are its answer to a different need: call records, analytics or automation. For the softphone case the skill links to `examples/smart-embed-postmessage-bridge.md`, and for the REST and webhook case it links to `references/deprecations-and-migrations.md`.